**The `ask` state covers all three tool-use events (Managed Agents, Python)**

`ask` is the call state that makes the Claude Managed Agents reference tool loop request approval and send `user.tool_confirmation` with `tool_use_id`. The check comes before any test of the event type, so it applies to `agent.custom_tool_use`, `agent.tool_use` and `agent.mcp_tool_use` alike:

```python
if state == "ask":
    return confirm
if call.type != "agent.custom_tool_use" or state in ("deny", "closed"):
    return None
```

`confirm` is the coroutine that prompts the user and sends the decision. Execution is narrower: the loop runs only `agent.custom_tool_use` calls, and only in state `allow`. It uses the beta API and requires Python 3.11+ and `anthropic` 2.19.0+.